Budget season has a farm-sensor reporting service weighing whether to let each day's conversation simply grow or to have older readings condensed automatically.

Compaction at a token threshold on the Messages API does the condensing once the prompt reaches a chosen trigger. Anthropic priced four settings on Claude Haiku 5.5 on October 21, 2026, using 45-request sessions, 10,000-token user turns, the default `medium` effort, adaptive thinking, no tools, and the 5-minute prompt cache. Cost per session at list prices:

- No compaction: $0.729 USD
- 150,000 tokens (the default): $0.272 USD
- 90,000 tokens: $0.082 USD
- 50,000 tokens (the lowest allowed): $0.075 USD

Each setting ran three sessions that agreed within 4%. The input was filler text with one-word replies, so summaries were short, at 184 to 640 output tokens. For the sensor service, 90,000 captures nearly all of the measured saving.